Hannah Idowu handles procurement contracts for a company that uses Claude. A colleague forwarded her news that the published availability numbers were now computed differently, and she asked whether she needed to reopen the agreement that sets the uptime her company is promised.

According to Anthropic, she does not need to on account of this change. On December 11, 2026, Anthropic announced that the Claude status page would calculate uptime from the share of requests that succeed in each five-minute window, where it had previously used posted incidents. In the same announcement, Anthropic stated that "Customer service level agreements (SLAs) don't change." An SLA is the contract that sets service commitments for a customer. The new method affects how the status page measures and displays uptime, and Hannah's agreement stays as it was.